**Teaching the AI Fluency Framework: What It Is and Where to Begin**

The AI Fluency Framework organizes work with AI around four competencies: Delegation, Description, Discernment and Diligence. Claude Academy offers a course on teaching AI Fluency. Its opening lesson, "Welcome & approaches to teaching AI Fluency," takes 30 minutes and addresses educators who have already been working with the Framework and are now ready to teach it to others.

The Framework operates on two levels at once. As a descriptive model, it gives an account of what happens when people work with AI. As a normative guide, it steers people toward better practices. An educator has to understand this dual nature, because students need to come away with two kinds of knowledge: how AI interactions work, and how to improve them.

The course sets out four approaches for presenting this material: linear, non-linear, focused and two-loops, the last also called loop-based. These are different entry points into the same Framework, and each suits different student contexts and learning objectives.

The linear approach follows the competencies in order, one step at a time: Delegation first, then Description, then Discernment, and finally Diligence. This sequence works best for beginners, who need structure and who build their skills sequentially. The other three approaches benefit more experienced students. The non-linear and two-loops approaches do so by reflecting real-world complexity, and the focused approach does so by providing greater depth.